**A CLI command to take out of migrated scripts**

A team adapting its `ant` CLI scripts for Claude Models on Google Cloud (Anthropic managed), the Anthropic-operated Claude API accessed with Google credentials, will find a worker command that can't be carried over. On this platform a self-hosted worker for Managed Agents is something the team writes itself, and the pre-built workers don't apply. The unsupported command to remove from those scripts is `ant beta:worker`.